**One long prompt that produces other prompts**

Turning a task description into a prompt template can itself be done with a prompt. Anthropic wrote a long one with three features: many examples of task descriptions and templates, encouragement for Claude to plan a template's structure first so that it has time to collect its thoughts, and a "spine" of XML tags marking where each section begins and ends to enhance legibility. The complete text was shared in a Colab notebook. This long prompt is the basis of the prompt generator in the Anthropic Console, announced on May 20, 2024.